To see which cost code a user attached to a Claude Code or Cowork session running on their own machine, read the session through the Claude Compliance API. Tagging works in eligible Claude Enterprise organizations, for local sessions outside a claude.ai project. It doesn't matter which of the three local session endpoints you call (list, retrieve or messages), because each includes the labels. They arrive in the `tags` field, for example `{"cost_code": "CC-4410"}`, an object whose format matches the `tags` object on a chat.